**Q: A teammate told me `--system-prompt-snapshot` does nothing when Claude Code runs on Amazon Bedrock. Is that still true?**

That describes versions before Claude Code v2.1.268. The flag controls whether Claude Code reuses the system prompt recorded on a conversation's first request (`on`) or rebuilds it each time (`off`). Prior to v2.1.268, sessions that don't fetch feature flags rebuilt the system prompt on every request, and `--system-prompt-snapshot` had no effect in them. That group included sessions on Amazon Bedrock, Google Cloud's Agent Platform, and Microsoft Foundry.

Your teammate is right only for those earlier releases, so check which version you have:

```bash
claude -v
```

If the number is below 2.1.268, expect per-request rebuilds on those platforms regardless of the flag. `claude update` moves you to the latest version.